**A coworker told me Zoom's Users API only handles Virtual Background files per user, so for a whole group there's nothing at group level. True?**

Your coworker is mistaken. The Zoom Users API has Virtual Background endpoints at both user level and group level, as listed in the Zoom plugin's reference in Anthropic's knowledge-work-plugins repository. At each level, POST uploads files and DELETE deletes them:

```
POST    /users/{userId}/settings/virtual_backgrounds     uploadVBuser
DELETE  /users/{userId}/settings/virtual_backgrounds     delUserVB
POST    /groups/{groupId}/settings/virtual_backgrounds   uploadGroupVB
DELETE  /groups/{groupId}/settings/virtual_backgrounds   delGroupVB
```

The operation IDs on the right do not follow one pattern: the user upload is `uploadVBuser`, while the group upload is `uploadGroupVB`.